**I'm new to the Claude Cookbooks and found an insurance manual for a company called Acme in the `cost_optimization/assets` folder. What's the first thing it covers? I don't know much about auto policies.**

The sample manual, written for the made-up insurer Acme Insurance, begins with Section 1, "Coverage Types & Definitions". It defines seven kinds of auto coverage and labels them with codes: collision (COV-COLL), comprehensive (COV-COMP), liability (COV-LIAB), uninsured/underinsured motorist (COV-UM / COV-UIM), personal injury protection (COV-PIP), rental reimbursement (COV-RENT) and full glass (COV-GLASS). Each entry says what Acme's fictional coverage pays for. Collision, for instance, covers damage from impact with another vehicle or object or from a rollover, while damage from animals or falling objects falls under comprehensive. The definitions are sample data for an invented company.